Dozens of comic-book lettering jobs run each day at a small publisher, one agent run per issue. The developer keeps a hand-written table that matches files to issues and would like to ask directly which files belong to a given run.

In Managed Agents on Claude Platform, each run is a session, and `client.beta.files.list` in the TypeScript SDK can be scoped to one. Set `scope_id` to `session.id` and send the beta flag `betas: ["managed-agents-2026-04-01"]`.

```typescript
const files = await client.beta.files.list({
  scope_id: session.id,
  betas: ["managed-agents-2026-04-01"],
});
for (const f of files.data) {
  if (!f.downloadable) continue;
  console.log(f.id, f.filename);
}
```

The result is broader than the agent's work. Alongside the outputs written to `/mnt/session/outputs/`, it includes the input files mounted into the session, such as the issue's script. Skip any entry whose `downloadable` field is false. If the list is empty right after `session.status_idle`, retry once or twice, since indexing lags by about 1-3 seconds.